**Q: Just confirming: when Claude changes something in ClickFunnels through the connector, that goes through the ClickFunnels API under my own permissions?**

Yes. The Claude marketplace listing for the ClickFunnels connector states: "Every write action is performed through the ClickFunnels V2 API with your permissions." That sentence specifies two things. The route is version 2 of the ClickFunnels API, and the authority behind each write is yours as the connected user. It covers every write action, whether Claude is creating a new record or updating an existing one. You also shape that access at connection time, when you choose which workspaces Claude can reach and grant read/write permissions for each category.